**Q: What does "match.hosts: a network rule of the organization that this API cannot change blocks requests to a host" actually mean? It came back when I tried to allow a host in Claude Tag.**

Your organization already blocks that host, and the blocking entry is one that the Claude Tag API can't change. The error code is `credential_host_restricted`, with status `400`. Despite "credential" in its name, it also appears on domain entry requests, and the `match.hosts` prefix marks that case.

"Network rule" is the message's term for a domain entry. Two examples of entries beyond the API's reach are a read-only entry and an entry that lives in a Bundle that the API can't change. The Claude Tag API is in beta and is limited to Claude Enterprise organizations.